**Q: I assumed `/design-system extend` in Anthropic's Design plugin goes straight to props and variants for the new component. True?**

No, two things come before the design. The design-system skill's extend template starts with the problem, meaning the user need or gap that the new component addresses. An existing patterns table follows, listing related components, what each shares with the new one and why it is not enough.

Only then does the proposed design appear, with its API/props, variants, states and the design tokens used. Those tokens, the atomic values of the visual language, are listed for colors, spacing and typography. The template closes with accessibility and with open questions, such as decisions that need design review and edge cases to resolve.